A routing function in a newsroom research assistant treats any answer other than a refusal as permission to move a publisher's traffic. It also crashes in Python when the approval field comes back as `None`.

For Enterprise Frontier Safeguards (EFS) on Claude Platform, the function should read `programs.efs.status` on the customer's user profile and separate these cases:

- `pending`: Anthropic hasn't decided. The publisher's requests stay out of the workspace with EFS on, and the function checks again later.
- `active`: The customer is approved, but onboarding continues only once the `storage` and `human_review_exemption` features are `active` as well.

The crash is another case. When `programs.efs` is `null`, the customer has no EFS status. That value appears as `None` in Python and Rust, `nil` in Ruby, and `Optional.empty()` in Java.